A repository can disable Claude Code's recording of files changed during Bash commands, but it can't enable it. Putting `false` in `.claude/settings.json` or `.claude/settings.local.json` stops the recording, except where a higher-precedence file says `true`. Putting `true` in those same files doesn't start it. To switch recording on, set `bashEditDiffEnabled` to `true` in your user settings, in managed settings, or in JSON given to the `--settings` flag. The key is available in Claude Code v2.1.269 or later.